Approved playbook changes in Anthropic's `commercial-legal` plugin all land in one place, the team's practice profile. After an attorney approves a proposal from the playbook-monitor agent through the `review-proposals` skill, which ships in the anthropics/claude-for-legal repository, the change is applied to a `CLAUDE.md` file kept in the plugin's config directory at this path:

```
~/.claude/plugins/config/claude-for-legal/commercial-legal/CLAUDE.md
```